**Our iOS app embeds Zoom through the Meeting SDK, and audio gets odd after an interruption or after the user comes back from the background. My hunch is that we have to refresh the meeting's media state ourselves at that point. Correct?**

Your hunch matches the published advice. The Zoom plugin for Claude, in Anthropic's `knowledge-work-plugins` repository, has an iOS troubleshooting guide that covers audio route or interruption issues. It says to re-sync meeting media state after an interruption or a return from the background.

The guide pairs that with one more step: handle route changes explicitly. In practice your app has three moments to cover, namely an audio route change, the end of an interruption, and a return from the background.